**Which file steers a local code review in Claude Code**

A team that wants local Claude Code reviews to follow its own written guidance needs that guidance in a specific place: the repository root, on the default branch. The file there is named `REVIEW.md`, and the command that honors it is `/code-review`. Local reviews started following this file with version 2.1.333 of Claude Code, dated November 30, 2026.